**Q: How much admin work has Attention's sales platform taken off reps' hands in total?**

More than 1.6 million hours, by the company's own estimate. In Anthropic's case study on Attention, whose AI agents use Claude to automate sales administration, Attention estimated that it had automated over 1.6 million hours of admin work. The company also put the figure on a per-conversation basis: about 20 minutes of admin for each client interaction. The tasks in question are the ones that pile up after sales calls, such as updating CRM fields, writing follow-up emails and logging notes. Both numbers are Attention's estimates as of the case study, which frames the benefit as freeing sales reps to focus on closing deals.